**Accounting closes the books a few days into each month. Does Claude's per-project cost data lock on a similar schedule?**

There is no lock date. In the Usage and Cost Analytics API, a past month's total for a claude.ai project or a project tag value can still change, and no fixed date declares it final. A clean reconciliation doesn't settle it either: rows that add up to the month's overall total can change later. The practical routine has two steps. Store a copy of each month's report when you pull it, then request that same month again later and compare the rows with your saved copy. Reports grouped by project or project tag are in beta, for Claude Enterprise organizations with access to project tags.